**Decision guide: does the Turquoise plugin fit the question?**

An analyst with a question about healthcare prices can compare it with what the Turquoise plugin is meant to do. Turquoise, found among the plugins in the Claude Marketplace on claude.com, links Claude with Turquoise Health's proprietary pricing data so that the data can be queried and explored. Its listing names four uses, and each suits a different kind of question.

**How does a reimbursement rate measure against others?** This is benchmarking, meaning comparison with a reference point. The listing says that the plugin is useful for benchmarking reimbursement rates, the amounts paid to providers for care.

**How large is a market?** Sizing markets is the second use that the listing names.

**What does one payer pay in one place?** A payer is the organization, such as an insurer, that pays for care. According to the listing, Turquoise helps with "understanding what a payer pays in a given geography."

**How do rates differ between providers or between plans?** The listing's fourth use is comparing rates across providers and plans.

Behind these uses sit three capabilities. Users of the Turquoise plugin can search across healthcare entities, examine how the entities relate to each other, and analyze rates across service categories. The rates that the listing describes are in-network rates, those that apply when a provider is part of a plan's network. A question framed around in-network pricing therefore matches the analysis that the plugin is described as offering.